**Troubleshooting a Claude Managed Agents sandbox that reaches a blocked address**

An IPv6 address such as `2606:4700:4700::1111` can remain reachable from a sandbox pod if the cluster's network plugin doesn't enforce policies for IPv6, and the same holds for whichever IP version an address uses. A host firewall rule or network policy that you wrote can also open an address, in which case sandboxes need to be left out of it. In self-hosted Claude Managed Agents on Kubernetes, both situations commonly explain a failed startup check, the test that prevents such a sandbox from starting.